**How CLAUDE.md and output styles use context in Claude Code**

CLAUDE.md loads at session start in Claude Code, and the content of each file that loads then costs context on every request. Output styles, which set Claude's role, tone, and response format, also cost context on every request: the active style's full instructions are what loads. A style loads at session start and again when you switch styles. The Default style is the exception, since nothing loads for it.